**Q: If I tell `nano-banana-2` to edit a selfie rather than create an image, it should keep that slightly blurry phone look, right?**

Yes, that matches what the QuickDesign skill's avatar reference reports. It calls this an edit-style prompt and gives this example, where `@Image1` labels the uploaded selfie:

```
Edit @Image1: add a sneaker held in her right hand. Keep everything else identical.
```

According to the reference, wording like this nudges `nano-banana-2` toward modifying the original pixels in place and changing only the region you asked about. The photo's lighting, grain, color cast, slight blur and "phone selfie" quality are preserved, and the output looks as if the user had edited their own photo. The skill belongs to the quickdesign plugin in anthropics/claude-plugins-community.